`has_more` is the response field that tells a client of Anthropic's Compliance API whether to keep paging. Both pagination schemes return it: the cursor scheme (`after_id`, `before_id`) and the page-token scheme (`page`). The session endpoints, local and remote, are the exception. They return `next_page` with no `has_more`, and the walk is over when `next_page` is `null`.